A comment block at the top of a recycling company's Terraform file maps Slack IDs to the different IDs that Claude's Slack resources ask for. The developer maintains it by hand and once pasted the wrong one.

Terraform can do the lookup. Claude Tag gives a channel an `slch_` ID and a workspace an `slws_` ID. The `find_one_by` argument finds those IDs from Slack's own IDs. It is available on the data sources for a single item: `anthropic_beta_claude_tag_slack_channel` and `anthropic_beta_claude_tag_slack_workspace`. The `slws_` ID is what the workspace resource takes in `id`.

When the goal is a list, the plural data sources fit. `anthropic_beta_claude_tag_slack_channels` returns the channels that are set up in a workspace, and `anthropic_beta_claude_tag_slack_workspaces` returns the workspaces that are set up. All of these rely on the beta Claude Tag API, which only Claude Enterprise organizations can use.